When a Zoom Meeting SDK app on Linux authenticates with an invalid JWT token, the matching result is `AUTHRET_JWTTOKENWRONG`. An empty key or secret corresponds to `AUTHRET_KEYORSECRETEMPTY`, and an operation that timed out to `AUTHRET_OVERTIME`. Successful authentication is signaled by `AUTHRET_SUCCESS`. The partner-built Zoom plugin's Linux reference, kept in `anthropics/knowledge-work-plugins`, presents these four as values of the type `AuthResult`.